`requires_action` is the stop reason type that tells a Go client tailing a Claude Managed Agents session to stay on the stream. It arrives in `event.StopReason.Type` of a `BetaManagedAgentsSessionStatusIdleEvent` and means the session is waiting on the client. Each paused call is answered at that call's own event. An idle event with any other stop reason type is the signal to break out of the tail loop.

```go
case anthropic.BetaManagedAgentsSessionStatusIdleEvent:
    if event.StopReason.Type != "requires_action" {
        break tail
    }
```